Producing all 25 required charts for an initiating-coverage report takes four inputs at once: finished company research, a finished financial model, a finished valuation, and access to outside data. The split is 9 + 8 + 6 + 2, with nine charts fed by the research (Task 1), eight by the model (Task 2), six by the valuation (Task 3) and two by external providers. This mapping belongs to Task 4, the chart generation step of the equity-research initiating-coverage skill in Anthropic's `anthropics/financial-services` repository.